To find out whether typed prompts and tool inputs from a Claude Desktop on third-party (3P) device reach the OpenTelemetry Collector, plant a marker and look for it in the log files that the collector stores. The marker needs a fresh name each time, limited to letters, digits, and hyphens and used identically in the prompt and the search, which keeps earlier checks out of the results. Sent in a new task or new Code session, and approved if Claude asks to run it, the test prompt is `Run this command: echo laptop1-capture-check`, where `laptop1` is the part to replace.